**Host preparation for memory stores: `/mnt/memory` and nothing below it**

`/mnt/memory` holds the memory stores that a self-hosted worker downloads for Claude Managed Agents sessions (beta on the Claude API). The worker is the process on your host that claims sessions and mounts their stores. Create this parent directory before the worker starts, and make it writable by the user the worker runs as. Nothing else needs advance creation. Each store's own directory beneath it is made and removed by the worker, so leave those paths absent. On macOS, `/mnt/memory` is reached through a symbolic link instead of being created directly.